**Q: My Skill upload to the Claude API came back as a 400 with `storage_quota_exceeded`. I figured it's a rate limit, so should I just wait and try again?**

Waiting isn't the remedy here, because this error is about stored files. When the Claude API's Create Skill endpoint, `POST /v1/skills`, returns HTTP 400 with `storage_quota_exceeded` in `error.details.error_code`, your organization's file storage quota is exhausted. The quota applies to the organization. The fix has two steps in order: delete files to free up space, then retry the upload. The error on this endpoint that does call for a short wait is a different one, `cmek_context_unavailable` (HTTP 503), which should be retried in a few minutes.